While writing a validator for server replies, a QA engineer treats every named error type as a flat object with `code` at the top. Two types keep failing his checks, because their code sits one level deeper.

Those two are shaped differently in the Model Context Protocol (MCP) schema version 2026-07-28. `MissingRequiredClientCapabilityError` and `UnsupportedProtocolVersionError` describe whole JSON-RPC error responses and inherit from `JSONRPCErrorResponse`. Each has `jsonrpc: "2.0"`, an optional `id` of type `RequestId`, and an `error` field that holds the fixed code and required structured `data`:

```ts
interface UnsupportedProtocolVersionError {
  jsonrpc: "2.0";
  id?: RequestId;
  error: Error & {
    code: -32022;
    data: { supported: string[]; requested: string };
  };
}
```

`MissingRequiredClientCapabilityError` follows the same layout with code -32021 and `data` of `{ requiredCapabilities: ClientCapabilities }`. His validator should look inside `error`, require `data`, and accept a missing `id`.